The finance lead at a furniture retailer takes payments through two processors and keeps accounts in a separate system. She wants to know which channel brought in the most last quarter, how the two processors compare, and whether refunds are drifting upward.

These are ranking, comparison and trend questions, and the `finance-insights` skill in the Windsor.ai for Finance plugin for Claude is meant for them. Its description says it will "Report, rank, compare, and trend finance performance" across Stripe, QuickBooks, PayPal, Xero, Chargebee and Braintree, working through Windsor.ai. It is to be used when the user asks about topics such as revenue, charges and refunds.

Because the skill spans all six services, her comparison of, say, PayPal and Braintree falls within its scope, as does her question about the direction of refunds.